**`auto`, `always_allow` and mistyped MCP tool names**

`auto` and `always_allow` are permission policies under which a call can run without approval, and `auto` is the default for MCP toolsets in Claude Managed Agents on Amazon Bedrock (beta) where it is available. Under either one, a `configs` entry (C#, Go: `Configs`) whose name matches no tool holds nothing back: a call you intended to wait for a person can run unapproved. A wrong name can likewise leave enabled a tool that the entry was written to disable. No error reports either case.